Better output from an AI tool does not require a scientist to give up control of the work, the reasoning or the choices. Seven habits, usable on any task and with any AI tool rather than with Claude alone, serve both ends at once. Claude Academy's beta course AI Fluency for Scientists presents them in the part called "Build good habits for working with AI."